Choosing a different model is an alternative to prompt engineering for some goals in a Claude application. Latency and cost are two examples: they can sometimes be improved more easily by switching models than by reworking the prompt. This holds only in some cases, and it illustrates that prompt engineering is not the best solution for every success criterion.